**One activity type or several for attestations?**

*I assumed the Compliance API would have separate types for creating, editing and deleting a Security posture attestation. I can only find one. Am I missing some?*

You have the right one. In the Activity Feed, `org_security_control_attestation_updated` covers all of those cases for the organization's attestation of a security control. It records that someone recorded an attestation, changed it, saved it again, or cleared it. It also records that an attestation ended automatically, without a person acting.

To tell the cases apart, filter on that type and read the `action` field, whose listed values are `attested`, `changed`, `renewed`, `cleared` and `lapsed`. Pass through any other `action` value rather than rejecting the activity.